"Damage inconsistent with described facts" is a fraud indicator in the made-up Acme Insurance manual used by the desk_agent eval in anthropics/claude-cookbooks. Step 9.9 allows it to be scored in two cases only: the appraiser says so in the file notes, or two or more estimate lines were removed under 9.4 item 1, the check that drops catalogue lines outside the areas the appraiser confirmed. The desk assistant is told, "Do not score it on your own view of the estimate."